Setting the default encryption of an Amazon S3 customer-owned storage bucket to a new key is one step in changing keys under Enterprise Frontier Safeguards (beta), for setups whose IAM roles you created with your own tooling. Two conditions apply to that step. The new key is named by its key ARN. It must also meet the requirements for a bucket's key that apply when you create the bucket and its KMS key with your own tooling. Registering the bucket again and activating it come afterward.